**Q: Does the Compliance API show when an anti-abuse system blocks someone's login?**

Look for the activity type `abuse_decision_received` in `GET /v1/compliance/activities`. It records that an external anti-abuse service reported a consequential decision about a sign-in or sign-up attempt, so it covers new registrations as well as logins. You can filter for it:

```
GET /v1/compliance/activities?activity_types[]=abuse_decision_received
```

The `decision` field is the decision applied to the session, and its value is either `"blocked"` or `"unspecified"`. For correlation with the anti-abuse service, use `abuse_session_id`, which is that service's opaque session identifier. The session ID is optional and can be null, so not every record can be matched this way.